List Slack Workspaces is a beta organization endpoint of the Claude API for Claude Tag. It returns the Slack workspaces that the organization owns and that have been set up. The results are sorted by the `created_at` field, with the newest workspace first and older ones after it.

```
GET /v1/organizations/claude_tag/slack_workspaces
```